**How big is this message?**

Tunde transcribes oral history interviews for a regional archive, and some of them run very long. Before his script sends a transcript to Claude, he wants a number that tells him how large the message is, measured in tokens.

The Claude Messages API has a dedicated endpoint for that measurement. Count tokens in a Message is called with a POST request:

```
POST /v1/messages/count_tokens
```

Its purpose is to count the number of tokens in a Message. The path is the Messages path, `/v1/messages`, with `/count_tokens` appended, and the two endpoints do different work. `POST /v1/messages` has the model generate the next message in a conversation, while `POST /v1/messages/count_tokens` does the counting. When Tunde wants the size of a transcript, his script calls the second path.